**A gateway nickname hides a 1M window**

Diego's company serves Claude Sonnet 5 through a gateway under its own routing alias, `acme-claude-sonnet`. Developers using Claude Desktop on third-party (3P) complain that long Code sessions compact (condense the conversation) at around 200K tokens, although Claude Sonnet 5 has a native 1M context window.

Claude Desktop can't recognize the alias, so sessions assume 200K tokens. Diego sets `behavesAs`, which names the Claude model behind an ID and requires Claude Desktop 4.29.0 or later:

```json
{
  "inferenceModels": [
    {
      "name": "acme-claude-sonnet",
      "behavesAs": "claude-sonnet-5"
    }
  ]
}
```

New sessions on the alias assume Claude Sonnet 5's window. After users relaunch Claude Desktop and start a new session on the alias, it goes past 200K tokens without compacting. Diego does this only because the gateway's model accepts the larger requests.